A web page that re-renders on every fragment of a streamed Claude API reply can end up making an excessive number of DOM updates, since `content_block_delta` events, the stream's incremental content updates, fire per token or chunk. One remedy worth considering in a TypeScript web UI is to hold several tokens back and render them as a group. This practice is buffering, and the suggested amount is a few tokens.